Managing thought leadership content is the stated purpose of one TechWolf plugin on the Claude plugin marketplace. According to its listing, the plugin combines three kinds of components for that job: a visual editor, Claude Code skills, and utility scripts. That plugin is called Content Studio, and its page is at claude.com/marketplace/plugins/content-studio.